# Worked example: choosing credentials for an afternoon of Anthropic Console administration

Priya administers a Console organization and has three jobs for the Anthropic Admin API. Her `ant` CLI profile holds an OAuth token with the `org:admin` scope, bound to a workspace named Research.

**Job one: review the members of the Support workspace.** The token is bound to Research, but that does not stop her. On Admin API endpoints, an `org:admin` token can act beyond its own workspace.

**Job two: work with organization webhooks.** Her token cannot use `/v1/organizations/webhooks`, because Research is not the Default Workspace. She has these alternatives:

- an Admin API key
- a token bound to the Default Workspace
- a token with no workspace binding

For the unbound token she would log in with a brand-new profile, ask for that one scope alone, and name the base URL:

```bash
ant auth login --profile admin-unbound --scope "org:admin" --base-url https://api.anthropic.com
```

She picks the key instead. As an organization admin she creates an Admin API key in the Claude Console and exports it:

```bash
export ANTHROPIC_API_KEY=sk-ant-admin...
```

The CLI and the default SDK client read that variable automatically, and the key is good for most Admin API endpoints. An organization-scoped API key linked to a user or service account goes in the same variable and also covers most endpoints.

**Job three: put a spend limit on the Support workspace.** The accessor `client.beta.organization.spend_limits` is among the endpoints for Claude Enterprise organizations. Priya's Console organization can use it only if it is one of those in the early-access preview. If it is, her admin credential lets her set the limit, and later read, list or delete limits at the workspace or organization level.